For reporting, simulation and risk-detection scripts that are meant for Claude Code, the Claude marketplace lists a plugin offering all three kinds. The same package also includes the Phished MCP, so the scripts and the MCP come together in one plugin. This plugin is named Phished, and its entry among the marketplace's plugins is marked as Anthropic verified.